Two or more prompts can have their outputs placed side by side so that a developer can compare them directly. Fast iteration comes from a related capability: making a new version of a prompt and running the existing test suite against it again. Anthropic described both on July 9, 2024 as ways to evaluate model responses and refine prompts in the Anthropic Console.